An IT administrator at an accounting firm has set up the Claude Office add-in to call the firm's own cloud instead of Anthropic's API. Most staff share the same settings, but a few need their own access token, and one group needs a different region. She wants to know how to give individuals their own values.

The tool for this is the `/claude-for-msft-365-install:update-user-attrs` command. It belongs to the `claude-for-msft-365-install` plugin in the anthropics/financial-services GitHub repository, which is admin tooling for pointing the add-in at Vertex AI, Bedrock or an LLM gateway. The command sets per-user config, such as tokens and region overrides, by writing Azure AD extension attributes, which are extra fields stored on each user's directory record. She installs the plugin and then runs the command inside the session:

```bash
claude plugin marketplace add anthropics/financial-services
claude plugin install claude-for-msft-365-install@claude-for-financial-services
```